The FullEnrich plugin for Claude, used to find B2B contacts and companies, includes six tools whose names begin with `search_` or `list_`. The three search tools are:

- `search_people`
- `search_companies`
- `search_contact_by_email`

The three list tools are:

- `list_industries`
- `list_seniorities`
- `list_functions_subfunctions`

These six appear in FullEnrich's Claude marketplace listing alongside its enrichment, export and credit-balance tools.